A parcel-tracking assistant running on Claude Opus 5 sometimes replies in prose when the developer needs it to look something up. One screen must always trigger some lookup, either by tracking number or by address. Another screen must always call `track_parcel` specifically.

The Claude API's `tool_choice` parameter has two values that force tool use. The first requires Claude to use at least one tool and fits the screen with two possible lookups:

```json
"tool_choice": {"type": "any"}
```

The second requires Claude to use the tool that it names:

```json
"tool_choice": {"type": "tool", "name": "track_parcel"}
```

Claude Opus 5 and Claude Fable 5 accept both. Support depends on the model: Claude Fable 5.2 and 5.1, Claude Mythos 5.2 and 5.1, Claude Opus 5.6 and 5.5, and Claude Sonnet 5.6 and 5.5 return a 400 for them.